**Did Anthropic ever put out something summing up the new Claude app features from late 2025?**

Yes. On November 20, 2025, Anthropic published an article about the Claude apps titled "What's new in Claude: Turning Claude into your thinking partner." It looked back at features shipped over the preceding few months and named memory, voice and file creation among them. The article argued that these additions were more than separate updates: in its words, "Together, they add up to something bigger: Claude as a thinking partner." It then walked through remembering conversations, talking ideas through out loud, and using Claude on mobile, in the browser and with connected tools.